**Ticket: new Admin API key for Claude Academy data**

*To:* primary owner of our Claude Enterprise organization
*From:* people analytics

**Request.** Please create an Enterprise Admin API key in claude.ai with the `read:academy` scope. We need it to list Claude Academy enrollments, the records of which member took which course.

**Why our current Admin API key won't do.** It lacks that scope, and `read:academy` can't be added to an existing key.

**Eligibility.** Only Claude Enterprise organizations can use the enrollments endpoint, and those with HIPAA readiness enabled are excluded. Please confirm that it is off for us.

**Where to create it.** The key reads just the organization in which it is created, so it must be made in the one whose members we report on.

**Handling.** Whoever has the key can read members' email addresses and course records. Please place it straight into the secrets manager.

**Acceptance check.** With the latest Python SDK installed and the key in `ANTHROPIC_API_KEY`, we will run:

```python
import anthropic

client = anthropic.Anthropic()

count = 0
for enrollment in client.organization.academy.enrollments.list(
    order_by="updated_at", order="asc", limit=1000
):
    count += 1
print(count)
```

The SDK fetches additional pages while the loop runs, so `limit=1000` is a page size and the count can exceed it. Underneath, each response carries a `data` array of enrollments and a `next_page` field, which is `null` in a single-page sample response. If `data` comes back empty and the script prints 0, no enrollments count toward our organization. Anyone who checks with the `ant` CLI instead needs its latest version too.